**Q: Flipped the admin toggles for Claude Projects on our Enterprise org. How do I verify it worked?**

Go to claude.ai/code/projects/browse and check that the page has a **New project** button. If the button is there, Projects are on. The check is the same for Team and Enterprise organizations.

If it's missing, confirm that an Owner turned on all three required settings in order: **Cloud sessions** under **Organization settings > Claude Code**, **Chat and Cowork unified** under **Organization settings > Capabilities**, and **Project coordinator** under **Organization settings > Projects**. Projects are in public beta, and some organizations can't use them, so review the organization and seat requirements too.